**Claude reads our tracker fine in #platform but says it has no access in #support. Same Slack workspace. Is the connection broken?**

Probably not. Claude Tag, the Claude app that answers `@Claude` mentions in Slack, applies access per place. Connecting a service once doesn't open it everywhere. A channel can get a connector (Claude's link to an outside service) by three routes: it is added on the channel's own page, it comes from the channel's workspace, or it is held by a bundle that applies to the channel. Your #platform channel has the connector through one of those routes, and #support most likely has it through none of them. The fix is to apply the connector to #support, then test in a new thread there.